To keep client work apart, a freelancer gave her coding assistant a dedicated settings folder for a florist's bouquet-message project. She later signs in again from the terminal and notices that the assistant, and an agent she built for the project, don't follow the new login.

Claude Code and the Claude Agent SDK normally honor the same profile resolution as Anthropic's `ant` CLI, where a profile is the saved login that `ant auth login` stores. The exception needs two conditions together: `CLAUDE_CONFIG_DIR` is set, and the directory it names has a profile of its own. Such a profile is named `claude-code-` followed by eight characters.

She should check both. If the variable is set and that profile exists, neither tool follows `ant`'s resolution. If the variable is unset, or the directory has no such profile, both honor it. `ant auth status` shows which source and profile won for `ant`.